**Resolving an unrecognised network during a Tres wallet import**

Wallet lists sometimes carry a network name that is not recognised. To recover, Claude picks the closest value in `ParentPlatform`, the TRES enum of platform values, by fuzzy matching. The match is not applied silently: a warning banner is displayed and the user is asked to confirm it. This rule belongs to tres-wallets-upload, a skill of the TRES Finance plugin for Claude Code.